**Q: I work on auth and was looking for the MCP Authorization working group. Did it disappear? What discussion groups are there?**

Authorization is listed among the interest groups of the Model Context Protocol (MCP) project, not among its working groups. An interest group identifies and discusses a problem, is led by Facilitators, and reaches non-binding decisions by rough consensus. The project has seven of them: Agents, Authorization, Enterprise, Financial Services, Scientific Computing, Security, and Tool Annotations. You can take part in the Authorization group's work without being a member, and you may also join in with others, such as Security, as far as your time allows.